**`categorical_covariate_keys` in scVI setup**

`categorical_covariate_keys` is an argument to `scvi.model.SCVI.setup_anndata`, the call that registers an AnnData object with scVI. It lets the model include categorical covariates in addition to batch. The scRNA-seq integration reference in the scvi-tools skill of Anthropic's bio-research plugin passes it a list, `["donor", "technology"]` in its example, next to `layer="counts"` and `batch_key="batch"`, and then creates and trains the model.

```python
scvi.model.SCVI.setup_anndata(
    adata,
    layer="counts",
    batch_key="batch",
    categorical_covariate_keys=["donor", "technology"]
)

model = scvi.model.SCVI(adata, n_latent=30)
model.train()
```